`check_and_warn`, imported from `computer_use.preflight`, is the macOS permission preflight of the computer-use-best-practices demo in Anthropic's claude-quickstarts repository. Passing `require=False` runs it non-fatally:

```bash
python -c "from computer_use.preflight import check_and_warn; check_and_warn(require=False)"
```

The demo's `first-run` skill, which guides new users, has Claude run this command and explain any warnings. The permissions are needed only for the desktop `computer` tool, so a browser-only first task can go ahead without them.